`ant beta:sessions list --status running` shows which sessions are still active while you drain a self-hosted Claude Managed Agents deployment before an upgrade. First stop your clients from sending messages. Then, in a second terminal that points to your server, repeat the command until no session is running. If a session doesn't finish, interrupt the agent.

```bash
ant beta:sessions list --status running
```